**Scoping `match` for AWS federation rules**

The `match` block decides which tokens a Claude API Workload Identity Federation (WIF) rule accepts. For AWS workloads, lock it to the narrowest scope that fits the use case. When production, staging and development workloads all need access, give each environment a distinct rule. Widening a single `subject_prefix` until it covers all three is the pattern to avoid.